**We're backfilling category labels for our entire product catalog with Claude. My lead says to open lots of parallel streams. Better idea?**

Use batch processing. It is the Claude Platform option for working through large volumes of requests asynchronously, and it fits when you don't need real-time responses. A catalog backfill is that kind of job, since no person is watching the labels appear.

Streaming solves a different problem. Setting `"stream": true` on a Messages API request delivers one response incrementally, which helps when text should be processed or displayed as it arrives. The deciding question is whether anything depends on an immediate answer. For a high-volume job whose results can come later, batch processing is the match.